Somewhere in a long transcript, a choir's rehearsal-planning agent dropped the tenor section. The developer has been scrolling for the word "tenor" and then sending a teammate screenshots with arrows drawn on them.

The Console session viewer for Claude Managed Agents (Console sidebar, **Managed Agents**, **Sessions**; Developers and Admins only) handles both steps. Its transcript has a **Filter events** box that matches an ID, an event type, a tool name or text. Typing `tenor` finds text matches, typing `agent.tool_use` finds events of that type, and pressing Enter steps between matches.

To send the teammate to the exact spot, append this to the session URL, with the real event ID filled in:

```
?event={event_id}
```

The deep link points at that particular event, which makes it handy to include in error reports alongside the session's Console link.